**Q: Hi! First day with Claude Managed Agents. I can see `agent.message` events coming through in my PHP loop, but how do I get at the words the agent actually wrote?**

The words are inside `$event->content`, which is a list of content blocks. Each block has a type, and the ones where `$block->type === 'text'` carry the string in `$block->text`. Walk the list and print only those:

```php
foreach ($stream as $event) {
    match ($event->type) {
        'agent.message' => array_walk(
            $event->content,
            static fn($block) => $block->type === 'text' ? print($block->text) : null,
        ),
        default => null,
    };
}
```

In this snippet, `$stream` is the live event stream opened with `$client->beta->sessions->events->streamStream()` in the PHP SDK's beta namespace. The `default` arm lets other event types pass through untouched.